`claude-sonnet-5` identifies Claude Sonnet 5 on five platforms: the Claude API, Microsoft Foundry, Claude Platform on AWS, Claude Models on Google Cloud (Google managed) and Claude Models on Google Cloud (Anthropic managed). The two Amazon Bedrock offerings are the exceptions, and each has its own prefixed form:

```text
Amazon Bedrock:                   anthropic.claude-sonnet-5
Amazon Bedrock (bedrock-runtime): global.anthropic.claude-sonnet-5
```

The bedrock-runtime form is the longest of the three IDs because it places `global.` ahead of `anthropic.`.